**Telling whether a session uses server-managed settings**

To learn whether the configuration that an organization delivers from Anthropic's servers applies to a Claude Code session, look for the words `Enterprise managed settings` followed by `remote` in parentheses. That parenthetical marks server-managed settings, a feature of Claude for Teams and Claude for Enterprise plans. An administrator can ask the user to run `/status` in the session and report what appears on the `Setting sources` line.